**Q: What would I realistically use a `role: "system"` entry inside `messages` for? An example in TypeScript would help.**

In the Claude API, these mid-conversation system messages suit mode switches and injected state, meaning operator instructions that show up once a chat is already running. Turning on a terse mode is a typical case. The entry goes directly after the newest user message, as the last item:

```typescript
const response = await client.messages.create({
  model: MODEL_ID, // must support mid-conversation system messages
  max_tokens: 16000,
  system: STABLE_SYSTEM,
  messages: [
    ...history,
    { role: "user", content: userMessage },
    { role: "system", content: "Terse mode enabled - keep responses under 40 words." },
  ],
});
```

`MODEL_ID`, `STABLE_SYSTEM`, `history` and `userMessage` are your own values. If the model named in `model` lacks support for mid-conversation system messages, the API answers with a 400.